An irrigation-advice service for orchard growers runs on the Claude API, and a teammate posts a newly released Claude Platform setting in chat with the comment "should we just turn this on?"

The first question is whether it could cut latency at all. A new feature, model or setting deserves a test if it could mean fewer calls, a shorter time to first token (TTFT), fewer output tokens, faster output, or less time outside the model.

Passing that screen makes it a candidate and no more. The team reads its own documentation page, then classifies it by what it changes: a request and display setting, a loop and output change that alters what the model sees or writes, or a tradeoff that exchanges dollars, capability or answers for seconds. It must then pass the same eval as the established levers.